**When a writer wants to skip ahead or loses patience**

The user always keeps the ability to adjust a structured writing process with Claude. Signs of frustration call for Claude to admit the work is running longer than expected and to propose faster ways forward. A wish to skip a stage calls for a question: does the user want to skip it and write freeform? These rules are how doc-coauthoring, a skill in Anthropic's anthropics/skills GitHub repository, handles deviations from its workflow.